The `resources[]` array of a Claude Managed Agents session is where memory stores are attached. A memory store (public beta) is a workspace-scoped collection of small text documents that persists across sessions, and its entry sits in the same array as `file` and `github_repository` resources. This Python SDK call attaches one store:

```python
session = client.beta.sessions.create(
    agent=agent.id,
    environment_id=environment.id,
    resources=[
        {
            "type": "memory_store",
            "memory_store_id": store.id,
            "access": "read_write",
            "instructions": "User preferences and project context. Check before starting any task.",
        }
    ],
)
```